One codebase, two deployments: a fleet-telematics vendor runs its driver-report agent team on Amazon Bedrock for some customers and outside Bedrock for others. The developer hoped to share a single team configuration, advisor included, across both.

Claude Managed Agents (beta) differs by platform here. On Amazon Bedrock, the agent's `multiagent` field takes only the older `coordinator` type, and advisor models are not available:

```json
{"type": "coordinator", "agents": ["agent_abc123"]}
```

That type delegates only to the agents it lists and can't start workflow runs. Elsewhere, the newer `multiagent_20261001` type can be used, and it needs the `managed-agents-2026-04-01` beta header, which the SDK sets automatically on `client.beta.agents.*` and `client.beta.sessions.*` calls.

The vendor therefore keeps a `coordinator` block with no advisor for Bedrock and a `multiagent_20261001` block for the rest. If the API rejects the type, read the error and leave the beta headers unchanged.